**`CLAUDE_STREAM_IDLE_TIMEOUT_MS` with Claude apps gateway upstreams other than `provider: anthropic`**

`CLAUDE_STREAM_IDLE_TIMEOUT_MS` is the value to raise for your developers when a turn with a long thinking pause fails on a Claude apps gateway upstream other than `provider: anthropic`. In this failure, Claude Code ends a stream that delivered its first response event and then carried only keepalive pings. The proxy in front of the gateway logs one or two requests, each open for about 12.5 minutes, then a run of `504` errors.